Comparing models for an astronomy club's Q&A bot, a volunteer developer spots what looks like a typo. Rereading the stored observing guide costs the same on Claude Fable 5.2 as on Claude Opus 5.6, though Fable's input price is double.

The numbers are correct. In Claude's prompt caching, a cache hit is a later request retrieving stored content, and its price is a model-specific multiple of base input. Claude Fable 5.2 and Mythos 5.2 apply 0.025x to $8, while Claude Opus 5.6 and Opus 5.5 apply 0.05x to $4. Both arrive at $0.20 per million tokens.

A hit costs $0.10 per million tokens on Claude Sonnet 5.6 and Sonnet 5.5, and $0.25 on Claude Fable 5.1 and Mythos 5.1. The Mythos models have limited availability. Cache writes are charged separately, and there Fable 5.2 does cost more than Opus 5.6.